**A quick pass for harmless commands and a gate for a scanner**

Ingrid, a build engineer, has two wishes for her Claude Code plugin: trivial shell commands should be cleared without delay, and her existing scanning tool should be able to veto a file.

The plugin-dev toolkit's hook migration guide handles both with command hooks, which run scripts. For very fast checks (under 50ms), it matches the Bash command against a regex and exits 0 for safe commands:

```bash
command=$(echo "$input" | jq -r '.tool_input.command')

if [[ "$command" =~ ^(ls|pwd|echo)$ ]]; then
  exit 0  # Safe commands
fi
```

For external tools that give yes/no answers, it runs the scanner on the file. A nonzero exit status leads to the scan result being printed to stderr, followed by `exit 2`:

```bash
file_path=$(echo "$input" | jq -r '.tool_input.file_path')
scan_result=$(security-scanner "$file_path")

if [ "$?" -ne 0 ]; then
  echo "Security scan failed: $scan_result" >&2
  exit 2
fi
```